# Questions and Answers: veloVI Outputs and Their Plots

These answers describe the RNA velocity workflow in the veloVI reference of the scvi-tools skill, which belongs to the bio-research plugin in Anthropic's knowledge-work-plugins repository. Here `vae` is a trained veloVI model, `adata` is the AnnData object, `scv` is scvelo and `sc` is scanpy.

**What does a trained model provide, and where is it kept?**
Three estimates are drawn, each with `n_samples=25`. The result of `vae.get_velocity` is stored in `adata.layers["veloVI_velocity"]`, that of `vae.get_expression_fit` in `adata.layers["veloVI_expression"]`, and that of `vae.get_latent_time` in `adata.obs["veloVI_latent_time"]`.

**How is the velocity field drawn?**
The velocity graph is computed first, and streamlines are then plotted on UMAP.

```python
scv.tl.velocity_graph(adata, vkey="veloVI_velocity")
scv.pl.velocity_embedding_stream(
    adata, basis="umap", vkey="veloVI_velocity", color="cell_type"
)
```

Arrows for individual cells come from `scv.pl.velocity_embedding`, called with the same `basis` and `vkey` plus `arrow_length=3` and `arrow_size=2`.

**What is latent time?**
It is pseudotime obtained from velocity. The call `sc.pl.umap(adata, color="veloVI_latent_time", cmap="viridis")` displays it across the UMAP.

**Can single genes be examined?**
Two plots serve this purpose. Velocity phase portraits for a chosen list of genes come from this code:

```python
genes = ["SOX2", "PAX6", "DCX", "NEUROD1"]
scv.pl.velocity(adata, var_names=genes, vkey="veloVI_velocity", colorbar=True)
```

Gene dynamics are shown with `sc.pl.scatter`, which places `veloVI_latent_time` on the x axis and the gene's expression on the y axis, with points colored by cell type.